**Inherited code that nobody can explain**

The engineer who wrote the billing code at a meal-kit company has left, and Mei-Ling must now change how failed card charges are attempted again. She has started sketching the call chain on paper, but she keeps losing track of the branches and doesn't want to edit code she can't follow.

Claude Code, a coding agent that reads the repository, is suited to explaining a module, function, or subsystem before it is changed. Mei-Ling asks:

```
> walk me through how the payment retry logic works
```

Claude Code locates the relevant files, reads the implementation, and explains the control flow in plain language. The explanation covers entry points, decision branches, edge cases, and how the code connects to the rest of the system. To go deeper, she asks follow-up questions in the form "where does X get set."